**Sessions in the Claude Desktop Code tab**

A session in the Code tab of Claude Desktop, the app's Claude Code interface, is an independent conversation with its own context. Several sessions can run in parallel. To start one, click **+ New** or **New session** in the sidebar, or press **Cmd+N** on macOS or **Ctrl+N** on Windows. **Ctrl+Tab** and **Ctrl+Shift+Tab** switch between sessions.